**Q: I've seen drafted privacy language overpromise before. What keeps the privacy-legal policy-monitor skill from suggesting something reassuring that we can't actually honor?**

One of its written quality standards. The policy-monitor skill in the privacy-legal plugin (anthropics/claude-for-legal) says that suggested policy language should not make commitments the team can't keep. Its example is not drafting "we will never share location data" if the architecture has that data flowing to an analytics vendor. A companion standard says the draft should flag where a broader policy position change might be needed, rather than just a sentence addition. These are instructions for the drafting step. The skill doesn't change the policy itself, and a human reviews and approves every change.